A developer at a hotel chain builds a dashboard of blocked Claude prompts from the Activity Feed. One afternoon shows zero denials for a long stretch, and the chart labels it a clean period. A colleague remembers that the screening service was down that day.

The chain uses Inference hooks, available only on Claude Enterprise, where an AI security server returns allow or deny verdicts. Sustained webhook failures trip a circuit breaker that stops enforcement, and while it is tripped no per-request Inference hooks activities are recorded. That includes `inference_hooks_request_denied`, so the empty stretch says nothing about what users sent.

The feed does mark the event: each trip produces one `inference_hooks_circuit_breaker_tripped` activity, and this is its only record of the tripped window. The dashboard should read that activity type and flag the gap that follows it as a period without enforcement.